**`"inline_agents": {"type": "disabled"}`**

`"inline_agents": {"type": "disabled"}` stops unsaved agents from being defined in Claude Managed Agents (beta), leaving only the agents you list. It can go under `subagents`, under `workflows`, or under both. Wherever it appears, the neighboring `predefined_agents` list needs at least one agent, or the request fails with a 400 error. For updates, the server evaluates the settings as they stand after the update.

```json
"workflows": {
  "type": "enabled",
  "inline_agents": { "type": "disabled" },
  "predefined_agents": ["agent_01Lm4cV8yQ2tNs7XbKdR5h"]
}
```

The enclosing `multiagent_20261001` type is unavailable on Amazon Bedrock.